**Q: How does the chief of staff agent's sample hiring report wrap up?**

Three parts follow the go, pause and abort decision framework in `hiring_decision.md`, the sample report from the chief of staff agent example in anthropics/claude-cookbooks. First comes "Expected Outcomes by Quarter", covering Q3 2024, Q4 2024 and Q1 2025 for the fictional company TechStart Inc. Next is "Immediate Action Items", grouped as "This Week", "Next Week" and "Within 30 Days"; one item due within 30 days is "Hire Engineering Manager". Last is "Key Takeaways for Leadership", a numbered list of seven points that includes "Revenue Growth is Key" and "Management Matters". All projections in these closing parts are sample data for the Claude Agent SDK example.